Owen looks after infrastructure for a news publisher. He has turned on jailbreak detection in AWS and wants it to examine what developers type into Claude Code through the company's Claude apps gateway.

An Amazon Bedrock guardrail's prompt attacks filter needs input tags, markers that the gateway adds only when asked. Owen sets `input_tagging` inside the `guardrail` block and restarts the gateway:

```yaml
upstreams:
  - provider: bedrock
    region: us-east-1
    auth: {}
    guardrail:
      id: gr-abc123
      version: "1"
      input_tagging: user_messages
```

Every `bedrock` upstream in `gateway.yaml` must carry the same value, or the gateway refuses to start. The gateway server needs Claude Code v2.1.316 or later.

There is a trade-off to check. According to Amazon Bedrock's documentation, every filter in the guardrail stops evaluating untagged content once a request carries input tags. Owen should run the setting on a test gateway before he sets it on the one developers use.